**Another company I know never vets its customers for Enterprise Frontier Safeguards because they go to Anthropic themselves. How does that model work?**

It applies to platforms that Anthropic has told that their customers apply directly. For those platforms, two usual jobs in Enterprise Frontier Safeguards (EFS) for customer traffic (beta) fall away: they don't check a customer's eligibility, and they don't mark user profiles, the API records that identify each customer's requests, as eligible.

The arrangement also fixes who holds what. Every customer keeps their own bucket for safety data and their own key. Separate onboarding steps exist for a customer who applies to Anthropic. If Anthropic hasn't told you this, you check and mark customers yourself wherever eligibility is required, and Anthropic approves or declines each one.